Some users want full transparency into the tool calls Claude makes, while others want to see only the results. To cover that span, Anthropic gave the redesigned Claude Code desktop app, released on April 14, 2026, a way to dial the interface between those two ends. It takes the form of three view modes, named Verbose, Normal and Summary.